**The JSON patch that closes the move**

A JSON `replace` on `/metadata/ownerReferences/0/apiVersion` ends the self-hosted Claude Managed Agents move to Agent Sandbox `v1beta1` on GKE. It keeps deleted sandboxes from leaving volumes and Secrets behind. Run the loop in each environment's namespace:

```bash
for object in $(kubectl -n cma get pvc,secrets,pods,services -o jsonpath='{range .items[?(@.metadata.ownerReferences[0].apiVersion=="agents.x-k8s.io/v1alpha1")]}{.kind}/{.metadata.name} {end}'); do
  kubectl -n cma patch "$object" --type=json -p '[{"op":"replace","path":"/metadata/ownerReferences/0/apiVersion","value":"agents.x-k8s.io/v1beta1"}]'
done
```

Where an admission policy refuses Secret edits, drop `secrets,` from the loop. Then, each time a pre-move sandbox is deleted, delete the Secrets whose names start with `<sandbox-name>-nonce`, or its session can't get a new sandbox.